For project management tools, the search-strategies reference of Anthropic's cowork-plugin-customizer skill (in the knowledge-work-plugins repository) suggests a query over four product names joined by OR, plus a second query that joins two terms with AND:

```
"Asana" OR "Jira" OR "Linear" OR "Monday"
"sprint" AND "tickets"
```

Task links and project board mentions are the evidence it says to look for when identifying the organization's tool during plugin customization.